A catering marketplace meant for only one agent to hold its refund scope, yet every agent in its self-hosted Claude Managed Agents deployment gets it. In Keycloak, the client scope exists, and its **Scope** tab is empty.

The empty tab explains the symptom: a scope with no role goes to every agent. In a realm that accepts workload authorization grants, each of the MCP server's scopes is paired with a realm role of its own.

The administrator adds a realm role that holds no other role, and keeps it out of the default roles and out of every group. She then assigns it on the client scope's **Scope** tab. The refund agent's Keycloak user receives that role, and because roles changed, she repeats the role removal test.